To react to something happening in a Claude Code session, a script needs a way to learn what happened and a way to answer. The first need is met by event-specific JSON that arrives on standard input at the moment the event fires. The second is met by text printed to standard output or standard error, together with the exit code, which tells Claude Code how to continue. This exchange over stdin, stdout, stderr, and exit codes is how Claude Code hooks communicate.